**The `iss` claim and `issuer_url`**

`iss` is the JWT claim that names the token's issuer, and Workload Identity Federation on Claude Platform requires it to equal the `issuer_url` registered for the federation issuer. The comparison is byte for byte and covers the scheme, the port and any trailing slash. One differing character is enough to fail verification, and the token exchange then returns a `401` `authentication_error`.